"Where is the separate Enterprise URL?" a contractor asks while writing admin tooling for a podcast network. Editors there chat in Claude Enterprise (claude.ai), while the transcription product is built under a Claude Console (Claude Platform) organization. The contractor has stubbed out two base URLs and planned to share one credential, and both guesses are backwards.

The Admin API is one set of endpoints, all under `https://api.anthropic.com/v1/organizations/`, so a single base URL serves both organizations. The credentials are what differ: Claude Console and Claude Enterprise organizations authenticate with different Admin API keys, so the tool has to hold one for each. Each organization type also reaches a different subset of the endpoints. Workspaces, for instance, are available to Claude Console only, and groups are available to Claude Enterprise only. The tool should choose the key and the permitted calls by organization type.